**Q: I've used Claude API tools for a while and assumed every entry in `tools` needs a `name`. What name do I give computer use, and where would `defer_loading` go?**

Computer use doesn't get a name. Both the computer use tool and the browser use tool are client toolsets. A client toolset is one entry in `tools` that has no `name` and declares a fixed set of member tools.

Optional properties are split between two levels for these entries. The toolset entry itself accepts `cache_control` and `allowed_callers`, while `defer_loading` is set for each member tool. So apply `defer_loading` member by member, and keep the other two properties on the entry.